**`schedule` in a Managed Agents deployment**

`schedule` is the object that describes the timing of a Claude Managed Agents deployment (beta), a configured agent instance whose schedule is optional. In the Claude API's Get Deployment example response it has `"type": "cron"`, a cron `expression`, a `timezone`, a `last_run_at` timestamp and an `upcoming_runs_at` array. The expression `0 9 * * 1-5` means 9:00 on weekdays.

```json
"schedule": {
  "expression": "0 9 * * 1-5",
  "timezone": "America/Los_Angeles",
  "type": "cron",
  "last_run_at": "2026-03-16T16:00:09Z",
  "upcoming_runs_at": [
    "2026-03-17T16:00:00Z",
    "2026-03-18T16:00:00Z"
  ]
}
```